**How two deployment choices narrow Claude Enterprise analytics**

Using Claude Code through Amazon Bedrock and using customer-managed encryption keys (CMEK) both reduce what the Claude Enterprise Analytics API reports, but they do so differently. Bedrock usage is absent: the API returns no Claude Code activity for it. Under CMEK, Anthropic withholds certain details of Claude Code and Cowork use from usage analytics to protect the organization's data, so particular numbers come back as zero or below actual use.

| Setup | Number | Effect |
| --- | --- | --- |
| Amazon Bedrock | Claude Code activity for that usage | Not returned |
| CMEK | `lines_of_code` (lines added and removed) | Can be zero |
| CMEK | `commit_count` | Can be zero |
| CMEK | `pull_request_count` | Can fall below the true count |
| CMEK | Skills a user launches by typing a slash command such as `/skill-name` in Claude Code or Cowork | Not counted |
| CMEK | `distinct_connectors_used_count` in user activity | Can be low on any date |
| CMEK | `distinct_user_count` and `unclassified_call_count` in connector usage | Can be low on any date |

The three code-change fields are in `claude_code_metrics.core_metrics` on user activity records. The slash-command gap affects skill usage and the Cowork skill counts in user activity, whereas skills that Claude invokes with no slash command are still included. An organization on CMEK should not use the code-change or skill numbers to gauge how much Claude Code or Cowork it uses.

The connector rows have a wider reach than CMEK. Certain other data-handling restrictions can lower the same three connector fields, and the organization's Anthropic account team can say whether one is in effect.